An oncologist designing a cancer trial wants to track new, different cancers that appear in treated patients, along with accidental overdoses, and she can't find a place for them under the ordinary side-effect headings.

The clinical protocol template in the clinical-trial-protocol skill, from Anthropic's anthropics/healthcare repository, provides section 8.3.8, Events of Special Interest. It is for any other events that merit reporting to the sponsor, study leadership, the Institutional Review Board (IRB) and regulatory agencies. Its own example fits her case: in oncology trials, secondary malignancies are often captured. The section also takes reportable events not already included in previous sections, such as cardiovascular and death events, medical device incidents (including malfunctions), laboratory test abnormalities and study intervention overdose. She describes both of her event types there. A trial with no such events keeps the heading and notes it as not applicable.